**When my URL check rejects something, does Claude find out, or does the call just vanish?**

Claude finds out, provided you reject with `ToolError`. In the beta SDK browser toolset, a URL policy is your function that vets each `navigate` URL. Raise `ToolError` in Python, or throw it in TypeScript, and two things follow: your driver's `navigate` is skipped, and Claude reads the error's message. Returning nothing means the URL is allowed.

```typescript
import { type BetaURLContext, ToolError } from "@anthropic-ai/sdk/helpers/beta/toolsets";

function urlPolicy(ctx: BetaURLContext, url: string): void {
  if (!isAllowed(url)) {
    throw new ToolError(`blocked: ${url} is not on an allowed host`);
  }
}
```

Here `isAllowed` stands for your own boolean check of the URL. The Python equivalent is `raise ToolError(f"blocked: {url} is not on an allowed host")`.